Shoppers on a used-car comparison service sometimes get half an answer. The loop behind it, written with the Python SDK's `client.messages.stream(...)` and Claude Opus 5.6, quits whenever a response holds no `tool_use` block, and the logs for those cases show `pause_turn`.

A `stop_reason` of `"pause_turn"` on the Claude API means a server-side tool reached its iteration limit. The work can continue: append the assistant turn and send the request again, adding no tool results.

```python
response = stream.get_final_message()

if response.stop_reason == "pause_turn":
    messages.append({"role": "assistant", "content": response.content})
    continue

tool_uses = [b for b in response.content if b.type == "tool_use"]
```

Placement matters. The pause check sits ahead of the search for tool calls, so the "nothing to run" exit never mistakes a paused turn for a finished one.